**Q: I entered `0 9 * * 1-5` as a custom cron for a Claude Code scheduled task. That means 9 AM my time on weekdays, same as the presets, right?**

No. Preset frequencies use your local time zone, but in a Claude Code cloud scheduled task (research preview) a cron expression made of five fields alone is read in UTC. Your `0 9 * * 1-5` runs at 9:00 AM UTC on weekdays.

Look at how the field begins. If it opens with a `CRON_TZ=` prefix, you have two options: keep the prefix and write the hours in the zone it names, or delete the prefix and write the hours in UTC.